**Checking available Claude models from a terminal**

To see which Claude models can be used through the API, a single shell command is enough once an API key is stored in `ANTHROPIC_API_KEY`:

```bash
curl https://api.anthropic.com/v1/models \
    -H 'anthropic-version: 2026-10-21' \
    -H "Authorization: Bearer $ANTHROPIC_API_KEY"
```

The first header selects API version `2026-10-21`, and the second authenticates by sending the key after the word `Bearer`. The reply is JSON with a `data` array of models and pagination fields. This GET request to `/v1/models` is the Claude API's List Models method.